**`/context` in Claude Code on Amazon Bedrock**

`/context` is a Claude Code command that reports a token count for each tool group. When Claude Code runs on Amazon Bedrock, the command obtains those counts by sending the tool schemas to the Amazon Bedrock count-tokens API. The numbers therefore depend on Amazon Bedrock accepting that request. Claude Code versions before v2.1.196 sent schemas that the API rejected, which left every tool group at 0 tokens, so use v2.1.196 or later.

```text
/context
```